**Q: I'm picky about my reports and honestly struggle to put my standards into words. How can I get Claude Fable 5 to match them in Claude Cowork?**

Give it something concrete to judge against. Anthropic's example is sharing an early draft of a report along with the final version; Claude works out your standards from what changed between the two.

According to Anthropic, Claude Fable 5 uses the context you share (your prompt, files, folders and connected tools) in two ways during a Claude Cowork task. When a question or decision point comes up mid-task, it looks for the answer in that context. It also uses the context to check its own work as it goes.